A developer at a small logistics firm has built an assistant on Claude that helps dispatchers plan routes. She wants it to carry what it picks up from one day to the next, and she would like to learn how by building something in a short, hands-on format.

The Code with Claude workshop "Agents that remember" fits that request. It runs for 45 minutes and has two parts. Participants first wire persistent memory, meaning memory that lasts beyond a single session, onto a Claude agent. They then use Dreaming to batch-consolidate past transcripts into structured recall, so that the records of earlier sessions are processed together into an organized form the agent can recall from. According to the workshop description, participants finish the 45 minutes with an agent that remembers across sessions.